Every add-on that the engineers at a logistics company want to install passes through Meera, the IT administrator. One request is for a Claude plugin that helps with Amazon's databases, and her first question is simple: does anyone know who actually made it?

The plugin is Databases on AWS, listed in the Claude marketplace on claude.com. Its page has a field named Developer tier, and the value shown there is Verified. The marketplace explains the label in one sentence: "Verified plugins come from developers whose identity Anthropic has verified." So Meera can record that Anthropic has verified the identity of the developer behind Databases on AWS. The explanation as worded concerns who the developer is. A Learn more prompt sits next to that explanation on the listing, and Meera can follow it before approving the request.